**Lookup guide: which Pi Security tool name matches which subject**

Pi Security, listed as a plugin in the Claude marketplace on claude.com as an "Agentic product security platform," can be added to Claude. This guide matches several of its subject areas to exact tool names.

**Is the subject a finding?** Two tools carry that word: `pi_findings_list` in the plural and `pi_finding_get` in the singular.

**Is it a gatekeeper item?** Decide first between issues and pull requests. For issues, the names are `pi_gatekeeper_issues_list` and `pi_gatekeeper_issue_get`. For pull requests, they are `pi_gatekeeper_prs_list` and `pi_gatekeeper_pr_get`. Those four are the whole gatekeeper group.

**Is it a remediation plan?** There are three tools, and the word "package" separates them. `pi_package_remediation_plan_prepare` and `pi_package_remediation_plan_fetch` include it, while `pi_remediation_plan_fetch` does not. Only the package variant has a `_prepare` tool in the listing.

**Is it a playbook?** The name that mentions tasks is `pi_playbook_task_query`, and the name that mentions comments is `pi_playbook_comment_create`.

**Is it the knowledge base?** One tool covers it, `pi_knowledgebase_query`, with "knowledgebase" written as a single word.

**Is it a report?** The upload tool is `pi_report_markdown_upload`.

**Is the name missing its prefix?** Then it is `whoami`, which the Pi Security plugin lists with no `pi_` in front.

The closing verb differs between groups and is easy to confuse. Findings and gatekeeper tools use `_get`, whereas remediation plan tools use `_fetch`.